An engineer is about to ship an unattended invoice-sorting service. She remembers approving a Google permissions prompt in her browser during setup, and she worries that the service will stall on a server where nobody can click anything.

The prompt she saw was Google's consent screen for the Claude Console, the web interface she opened for Claude Models on Google Cloud (Anthropic managed). That screen applies only to the Claude Console. API and SDK calls made from her own code aren't subject to it, so the invoice service needs no workaround for the prompt. It does need `roles/claude.user` on the project for the identity that makes the calls.

A teammate says he never saw the screen at all. He signs in with Workforce Identity Federation, and people who sign in that way don't get this consent screen.